**Three commands compared: Windsor.ai for Shopping Feeds**

Windsor.ai for Shopping Feeds, a plugin for Claude, includes three slash commands. They differ in the question that they answer, the platforms that they cover and what they do about fixes.

| Command | What it reports | Platforms | Fixes |
|---|---|---|---|
| `/feed-issues` | Products that are disapproved, demoted or pending | Google Merchant Center | Gives the fix for each issue |
| `/product-performance` | Spend, clicks, conversion value and ROAS per product, with free listing clicks | Google Ads Shopping and Performance Max, Microsoft Ads Shopping, Meta Ads catalog ads | None described |
| `/wasted-product-spend` | Products that spend without converting | Google Ads, Microsoft Ads, Meta Ads catalog ads | Fixes run after the user approves them |

`/feed-issues` is the one command of the three that concerns product status rather than advertising results. Its output is grouped by issue, and each issue carries a count of the products affected.

`/product-performance` is a measurement report with a stated time window, the last 30 days. ROAS in that report means return on ad spend. Paid figures appear together with clicks from free listings.

`/wasted-product-spend` narrows attention to a single group of products, those on which money is spent with no conversions. It carries an approval condition: the fixes that it offers are carried out only once the user has agreed to them.